A freelance developer, Omar, maintains a client's support tool that calls Claude through the Claude Platform. The client wants to move to the newest models but asks two questions first: what has to change in the code, and will the bill per token go up?

On the Claude Platform, the model IDs are:

```
claude-opus-5-6
claude-sonnet-5-6
```

The first selects Claude Opus 5.6 and the second Claude Sonnet 5.6. Input and output token prices are the same as for the 5.5 models, so the per-token rates hold steady. Omar should still test before switching, because Anthropic noted behavior changes: on both models, structured outputs no longer guarantee a schema match and thinking summaries no longer stream, and thinking is now always on in Sonnet 5.6.